**On-call runbook: Claude thinks too much or too little**

Use this runbook for services on Claude Platform that run adaptive thinking, where Claude determines for each request whether to think and how much. Start by confirming the problem with your own tests. By default, Claude thinks as much as the request and the model's default effort call for, and that default should stay until tests show too much or too little thinking. Effort is the setting that changes how often and how deeply Claude thinks.

| Observation | Action |
| --- | --- |
| Long reasoning on requests that don't need it | Lower effort. `medium` gives a moderate amount and can skip routine questions. `low` thinks as little as possible and skips thinking where speed matters most. |
| A fast, shallow answer to a request that needed care | Raise effort. At `high`, Claude thinks on most requests that gain from it, and deeply on complex ones. |
| Only some turns of a conversation are hard | Use per-message effort when the right depth changes partway through a cached conversation. |
| The model answers without thinking unless asked | Set `thinking` to `{"type": "adaptive"}`. |

If the amount is still wrong at the chosen level, add a system prompt line, which applies to every turn. To get more thinking:

```text
This task involves multistep reasoning. Think carefully before responding.
```

To get less:

```text
Thinking adds latency and should only be used when it will meaningfully improve answer quality, typically for problems that require multistep reasoning. When in doubt, respond directly.
```

On Claude Sonnet 5.6, asking for a direct answer can cause mistakes in multistep calculations. Open the conversation with the system prompt text from that model's prompting guide instead.